A risk analyst at a shipping agency got a supplier memo from Claude that doesn't look like the ones his committee is used to. He spends time reshaping it, and he can't tell which findings deserve a second look.

Two small changes improve a vendor review draft in Claude Cowork. First, he drops an example memo that he likes into the working folder, the folder on his computer that holds the vendor's documents and the risk framework. Claude matches that example's structure and voice. Second, he adds these words to the review prompt:

```
flag anything you're not confident about
```

With the uncertain points marked, he knows where to look first when he reviews the draft.